As a collection of skills grows, sorting it into subfolders by topic looks tidy, but the layout has to stay flat for the Claude Managed Agents beta. At session start, the platform scans a mounted GitHub repository for skill directories that sit one level under the root `.claude/skills`, and anything nested deeper isn't found. A code review skill filed in a `tools` folder, at `.claude/skills/tools/code-review/SKILL.md`, is therefore skipped. The location that works is `.claude/skills/code-review/SKILL.md`.